Multiplying a search count by the per-search fee gives too low a figure for a Claude API conversation that looks things up online. The results of each lookup are billed as input tokens at the model's standard rate, both as Claude goes on to further searches in that turn and in the conversation turns that follow. These token charges for search-generated content sit alongside the web search tool's $10 USD per 1,000 searches.